**Scraping Prometheus metrics from Claude Code runners**

To collect Prometheus metrics from a Claude Code self-hosted environment (Team and Enterprise plans, public beta), scrape the runners, the processes that execute cloud sessions on your hosts. Every runner exposes its own series, such as `claude_code_self_hosted_runner_poll_errors_total`, and no separate metrics port is involved: the port that answers `/healthz` also serves the metrics. The request to send to that port is `GET /metrics`.